A museum guide app first has Claude generate a set of exhibit fact cards, and the eval then grades visitor answers drawn from those cards. Card generation comes out a little different every time. To check for drift, the developer re-ran only the grader on last week's cards.

That check misses part of the noise. In eval hill-climbing, a no-change control is a run without the candidate change, scored alongside the candidate so the keep decision rests on a current number. When a stochastic build, here the card generation, sits between the lever being changed and the score, the control must re-run the build and not just the scorer. Adding reps (repeats of each prompt) doesn't fix it either: reps tighten only the noise they re-sample, and reusing one set of cards leaves build variance untouched. The control should regenerate the cards, then score.